Inference data from an organization's Anthropic workspaces can be written to a bucket in that organization's own cloud account. Every workspace that has the storage attached is one from which Anthropic writes such data. To manage that bucket as code, the Anthropic Terraform provider (public beta, source address `anthropics/anthropic`) offers a resource named `anthropic_beta_external_storage`.